**Let Claude fail first, then write the Skill**

Requirements that an author anticipates might never materialize, whereas a failure seen in an actual run is a real problem. To target the real ones, have Claude attempt representative tasks without any Skill and note exactly what went wrong or what context was lacking. Turn those gaps into three test scenarios. These scenarios are the Agent Skill's evaluations, and they should exist before extensive documentation does.